**BrowseComp and DeepSearchQA in the Claude Cookbook harness**

BrowseComp and DeepSearchQA are the two agentic search benchmarks targeted by the Messages API harness in the June 25, 2026 Claude Cookbook notebook. BrowseComp has 1,266 questions and comes from Wei et al., 2025 (OpenAI). DeepSearchQA has 900 questions and is available on Kaggle Benchmarks. The Python harness expects every dataset row to carry three fields, `problem`, `answer`, and `answer_type`, so each dataset's original schema has to be mapped onto those names at load time.